**Q: Running `claude -p` from a script, plain text output. No startup banner. Where do permission rule warnings end up?**

They go to stderr. In non-interactive mode (`-p`) with text output, Claude Code prints permission rule warnings there in their longer form, in place of the short row an interactive session shows below its banner. A deny rule with an unrecognized tool name produces:

```text
Permission deny rule "Bsh" matches no known tool — check for typos.
```

The full warning about a path rule such as `Write(docs/**)` that file permission checks never consult also lands on stderr in this mode. The behavior depends on the output format: with `--output-format json` or `stream-json`, or in a background session, Claude Code writes these warnings to the debug log instead.